If Argo CD 3.1 or later is given a chart version for a Claude Enterprise MCP tunnel, it deploys whatever chart the registry serves, which may not be the one you verified. Pinning by digest avoids that. Put the verified digest in the `targetRevision` field of the Application's `oci://` source, as shown, and add the values for the chart to that `source` block under `helm.valuesObject`.

```yaml
source:
  repoURL: oci://us-docker.pkg.dev/anthropic-public-registry/charts/tunnel
  path: .
  targetRevision: <chart-digest>
```